**Prerequisites for Chat and Cowork unified**

Chat and Cowork unified, the setting that turns on the unified Claude experience in a Claude Enterprise organization, depends on two other settings being on. One is Chat, and the other is Cloud code execution and file creation. Despite the setting's name, neither Cowork nor Cowork in the cloud has to be on for the unified experience to be turned on.